A podcast-hosting service already records traces for every upload: audio stored, transcript fetched, episode page published. The step where Claude writes show notes appears nowhere in those traces, so engineers keep a second log file open and match timestamps by eye.

The Anthropic SDK's OpenTelemetry support removes that second log. The SDK emits a span, which is a record of one unit of work in a trace, for each request it sends. Those spans appear in the team's observability platform nested in the application's own traces, so the show-notes request sits inside the upload trace it belongs to.

To set this up, the team upgrades to the latest Anthropic SDK and registers its tracer provider, the OpenTelemetry object that creates spans, before the first call it wants traced. The SDK uses that registered provider, so the existing SDK calls stay unchanged. The feature is stable.